# How to stop a connector's app from appearing in your Claude conversations

An interactive connector displays an app from a connected service, such as a task tracker's project board, inside a Claude conversation. One of the connector's tools opens that app. To keep the app out of your conversations, you set that tool to **Blocked**.

Blocking has a side effect. Claude loses the use of the blocked tool entirely, so a request that previously brought up the app, such as "Show my open tasks", may get no answer. The connector's other tools continue to work.

## In claude.ai on the web or the Claude desktop app

1. Go to your connectors at https://claude.ai/customize/connectors/yours and select the connector.
2. Under **Tool permissions**, find **Interactive tools**.
3. Select **Blocked**, either for the whole group or for a single tool.

## In Claude for iOS or Android

The mobile apps list a connector's tools without an **Interactive tools** group. Look up the names of the interactive tools on the web before you begin, then follow these steps:

1. Select **+** in the message box.
2. Select **Connectors**.
3. Select the connector to see its tools.
4. Choose **Blocked** for each tool whose name you noted.

## Reversing the block

Return to the place where you set **Blocked** and select **Needs approval** or **Always allow** for the tool. Either setting lets Claude use the tool again. Claude skips its approval question for a tool at **Always allow**, although on Team and Enterprise plans it may still ask before using a tool that can make changes, unless an admin allows it.